Salt Security's Claude Compliance API integration gives security teams a continuous, authoritative inventory of every MCP (Model Context Protocol) server connected to Claude Enterprise. It tracks servers that are added, removed, and active. The integration works through a single read-only scope, and that scope never touches prompts or conversation content.